A publishing tool lets Claude save article drafts through a tool call, and one draft was stored cut off mid-sentence. The input was still a valid string, so the schema accepted it: truncated tool input can pass validation.

The defence in the Claude TypeScript SDK's streaming tool runner (`client.beta.messages.toolRunner` with `stream: true`) is `stop_reason`, the field that says why a turn ended. Read it after `messageStream.finalMessage()` on every turn. When the turn carries a tool call, stop on anything other than `tool_use` or `pause_turn`. Releases of `@anthropic-ai/sdk` before 0.121.0 run that turn's tools anyway.

```typescript
const message = await messageStream.finalMessage();
const hasToolUse = message.content.some((b) => b.type === "tool_use");
if (hasToolUse && message.stop_reason !== "tool_use" && message.stop_reason !== "pause_turn") {
  throw new Error(`tool turn ended with ${message.stop_reason}`);
}
```

If a retry handler surrounds the loop, have it rethrow this error.